A Go service at an energy-trading analytics firm creates workspaces automatically, and its author needs the right field names for storage and encryption in the one that will carry customer traffic.

To create an Enterprise Frontier Safeguards (EFS) workspace with the Claude Platform Admin API, she sets both storage fields to the firm's bucket and adds the key field only if a customer-managed key is in use.

| API field | Go, C# | Java | PHP |
| --- | --- | --- | --- |
| `safeguards_storage` | `SafeguardsStorage` | `safeguardsStorage` | `safeguardsStorage` |
| `transcripts_storage` | `TranscriptsStorage` | `transcriptsStorage` | `transcriptsStorage` |
| `external_key_id` | `ExternalKeyID` | `externalKeyId` | `externalKeyID` |

In Go, `SafeguardsStorage` and `TranscriptsStorage` must point to the same bucket. If they name different ones, Transcripts (readable copies of prompts and responses) and Safety Cases might not arrive. Setting `ExternalKeyID` deserves a second look, because attaching a customer-managed key is permanent.